**`next_page` and `page` in List External Keys**

`next_page` is the pagination cursor in responses from the Claude API's List External Keys endpoint, `GET /v1/organizations/external_keys`. The cursor is an opaque string, and it is passed back in the optional `page` query parameter (`?page=`) to fetch the following page. A `next_page` of null means that there are no more results. Below, the shell variable `$NEXT_PAGE` holds the cursor from the previous response.

```bash
curl "https://api.anthropic.com/v1/organizations/external_keys?page=$NEXT_PAGE" \
    -H 'anthropic-version: 2026-10-21' \
    -H "Authorization: Bearer $ANTHROPIC_API_KEY"
```